**Storing a bearer token for an MCP server in a vault**

When an MCP server authenticates callers with a fixed bearer token, that token can be saved as a credential in a Managed Agents vault (beta) through the Claude API. The request pairs the token with the server's URL inside `auth`, and it can label the entry with a display name and metadata. The curl call below sends such a body to Create a Credential, with the credential type set to `static_bearer`.

```bash
curl https://api.anthropic.com/v1/vaults/$VAULT_ID/credentials \
    -H 'Content-Type: application/json' \
    -H 'anthropic-version: 2026-10-21' \
    -H 'anthropic-beta: managed-agents-2026-04-01' \
    -H "Authorization: Bearer $ANTHROPIC_API_KEY" \
    -d '{"auth": {"token": "bearer_exampletoken", "mcp_server_url": "https://example-server.modelcontextprotocol.io/sse", "type": "static_bearer"}, "display_name": "Example credential", "metadata": {"environment": "production"}}'
```